The list of available packages in the code execution tool documentation tells a developer which dependencies an Agent Skill can use on the Claude API. A Skill bundles instructions with optional resources such as scripts, and those scripts may rely on packages. Only pre-installed packages are available on this surface, and installing a new one during execution is not possible, so each dependency should be checked against the list.